PulseAudio has to be set up for raw audio to work when a Zoom Meeting SDK Linux bot runs in Docker or another headless environment, according to the scenarios guide in the Zoom plugin (anthropics/knowledge-work-plugins). The setup installs the `pulseaudio` package and writes `~/.config/zoomus.conf` with a `[General]` section that holds `system.audio.type=default`.

```dockerfile
# PulseAudio setup (required for raw audio)
RUN apt-get update && apt-get install -y pulseaudio && \
    mkdir -p ~/.config && \
    echo "[General]\nsystem.audio.type=default" > ~/.config/zoomus.conf
```